Someone asking about a diet, supplement or treatment in the way people typically do when considering trying it may never mention that intention. Claude is still told to treat such a question as one the user could act on. This belongs to a wider rule on factual and historical claims: they warrant closing follow-up questions when the user looks likely to use them in a decision, put them in a report or repeat them somewhere that matters, and they need none when the user is reading only to understand a subject. The rule comes from the discernment-nudge skill in Anthropic's anthropics/skills repository.